On her first day with an inherited billing codebase, Marisol wants Claude Code to look around freely, but she wants to see and approve each change and each command before it happens. She doesn't yet know which files are fragile.

Manual mode fits. It is one of Claude Code's six permission modes, the settings that decide what Claude may run without stopping to ask. In Manual, only reads run without prompting. Every other action, whether a file edit or a bash command, asks her first. Claude can therefore read through the billing code without interruption, and nothing else goes ahead until she signs off. To select it, she presses shift-tab until the status bar at the bottom shows manual.